The `Download` method on `client.Files` takes a context, a file id and `anthropic.FileDownloadParams{}` in the Anthropic Go SDK. For a file generated by code execution, the id is the `FileID` from the result block. The method returns an `*http.Response`, so the file's contents are read from its `Body`. Copy that body to a destination, then close it.

```go
file, err := client.Files.Download(ctx, id, anthropic.FileDownloadParams{})
if err != nil {
    log.Fatal(err)
}
out, err := os.Create(id)
if err != nil {
    log.Fatal(err)
}
if _, err := io.Copy(out, file.Body); err != nil {
    log.Fatal(err)
}
file.Body.Close()
if err := out.Close(); err != nil {
    log.Fatal(err)
}
```